A continue request on a Claude message thread leaves out `system` and `tools` and carries only the latest messages, yet the omitted parts still matter for prompt caching. The API adds up the entire conversation plus the system prompt and tool definitions when it decides whether caching can begin. A thread with a brief system prompt and two short turns may therefore have nothing cached despite a top-level `cache_control` on every request. Caching starts once that total reaches the minimum cacheable length. Message threads are in beta and need the `message-threads-2026-08-12` header.